To run and validate SQL against data held in an analytics platform, Claude needs tools for executing and checking queries. In the Claude marketplace connector for CorralData, that group consists of `execute_sql`, `lint_sql`, `validate_widget_query` and `get_query_context`. These four sit alongside the connector's other tools for tables and schemas, boards, board filters and widgets.